**Beginner question. If examples help so much, why not paste every past ticket into my Claude classification prompt?**

You're right that they help: examples are the most effective way to improve ticket classification performance with Claude, for instance in a router on `claude-haiku-5-5`. The difficulty appears when support requests are highly variable, because it can be hard to include enough examples in a single prompt.

In that situation, select examples per ticket. Keep a dataset of examples, use a vector database to run a similarity search over it for each incoming query, and retrieve the most relevant ones. Each Claude API request then carries the examples closest to the ticket being classified. Anthropic's classification recipe at https://platform.claude.com/cookbook/capabilities-classification-guide outlines the approach in detail.